**Q: I'm writing my first Claude Code plugin. What does the name in the manifest actually do, and can I skip it for now?**

You can't skip it. In `plugin.json`, the manifest file of a Claude Code plugin, `name` is a required field. It is a string in kebab-case, meaning lowercase words joined by hyphens, and it is the plugin's unique identifier:

```json
{
  "name": "test-automation-suite"
}
```

The manifest reference in Anthropic's plugin-dev plugin lists three uses for it. Claude Code identifies the plugin by this value, the value is used to detect conflicts with other plugins, and it can optionally be used for command namespacing.